**Slow file access and broken file watching on a WSL repository**

If a repository sits inside a WSL 2 distribution's filesystem and the work on it happens from Windows, file access is slow and file watching stops functioning. The cause is the network filesystem that Windows uses to reach those files. Moving the session to where the repository lives removes both problems. In Claude Code Desktop on Windows, that means starting a WSL session from the Code tab so the session runs inside the distribution.